# Support Thread: Working with Many Linked Organizations in the Compliance API

**Question.** Our Claude Enterprise parent has several linked organizations. We want to build eDiscovery user lists across them with the Claude Compliance API. Do we need a key per organization, and how do we keep the organizations straight as the set changes?

**Reply.** One key is enough. A Compliance Access Key that covers the parent returns data from every linked organization below it. The same key can support the other common directory uses, namely reporting dashboards and reconciling group membership with an external system of record.

For eDiscovery, the usual order is to list the users of the organizations you care about, filter them against your own external records, and pass the surviving user IDs into chat and project queries.

Identify each organization by the `uuid` from `GET /v1/compliance/organizations`, its canonical identifier. That value fills the `{org_uuid}` path parameter and comes back as `organization_uuid` on chat, project, session, and Activity Feed records.

Be careful with `organization_id`. On Activity Feed, chat, and project records it is `org_`-prefixed, which is also the form most other Anthropic APIs use. On chat and project records it is deprecated in favor of `organization_uuid`. In the Effective organization settings response, the same field name holds the bare UUID.

**Follow-up.** And the changing set?

**Reply.** Relist the organizations periodically and follow `next_page` through all pages every time. The Activity Feed also surfaces membership events under four activity types: `org_parent_join_proposal_created`, `org_join_proposal_decided`, `org_deletion_requested`, and `org_deleted_via_bulk`.